**Q: Our Claude API traffic goes through a gateway. Is the host hard-coded in the `ant` command-line tool, or can I point it elsewhere?**

The host is overridable. The Anthropic CLI (`ant`) accepts either the `ANTHROPIC_BASE_URL` environment variable or the `--base-url` flag. The variable applies to `ant` commands run in the environment where it is set, while the flag goes on an individual command. One interaction matters if you use stored login profiles: from `ant` 2.17.0, passing `--profile <name>` makes the request ignore `ANTHROPIC_BASE_URL`. Selecting the profile with the `ANTHROPIC_PROFILE` variable instead leaves `ANTHROPIC_BASE_URL` in effect.